**I'm new to the claude-cookbooks Kubernetes tier for hosting the Agent SDK. Since the gateway already checks bearer tokens, I assume it lets me rotate or revoke them. Is that right?**

It doesn't. The example ships without a real identity provider (IdP). Its tokens live in `GATEWAY_TENANTS`, a static map from bearer token to tenant, and nothing in the example handles issuance, rotation, revocation or per-tenant role-based access control (RBAC).

Anthropic's README says to swap the gateway's `authenticate()` function for your own IdP. The session ownership checks don't change when you do: the tenant that created a session still owns it, and other tenants still get a 403. The README calls the static token map a stand-in for real credentials and advises putting your IdP or API gateway in front before exposing the gateway publicly.